Resolve, IFS Nexus Black's AI assistant built on Claude, does two jobs at the William Grant & Sons distillery on Scotland's west coast. It predicts failures before they happen by reading complex plant schematics and connecting to the sensors already in place. During repairs, it diagnoses faults in real time, which Anthropic's customer story attributes to Claude's multimodal capabilities combined with IFS's domain expertise.